Between appointments, Noor, who runs an HVAC service, has a minute to learn whether the week's pay went into her books correctly. She needs a short answer that doesn't hide trouble.

The payroll-prep skill in Anthropic's small-business plugin tells Claude to report plainly after posting payroll. The example in its Books Sync reference reads:

> Posted to QuickBooks, March 20: USD 9,840 wages, USD 812 employer taxes, USD 10,652 cash.
> USD 7,210 allocated across four jobs, USD 2,630 unallocated.
> Entry balances and matches the Gusto debit.

The first line gives what was posted: wages, employer taxes and cash. The second splits wages between jobs and unallocated labor, which holds hours with no job assigned. The third says whether the entry balances and matches the payroll provider's debit. Any of the three failing to line up "gets said out loud, not smoothed over."